Sometimes extra Claude Code settings are needed for a single Claude Agent SDK session only. A Python developer can supply them in two forms: a settings file path or a JSON string written inline. A TypeScript developer has those two forms and may also hand over a settings object directly. Whichever form is used, the value goes in the `settings` option when the session starts.